**Q: Trimming spend on a tuned Claude app, current-generation model. My script only lowers effort, since lower tiers and lower effort are the cheap direction. Anything missing?**

One test is missing: the next model tier up, run at low effort. The assumption that a higher Claude tier costs more per run doesn't hold reliably. Measured per-run costs of adjacent tiers overlap, and a stronger model at low effort can come in cheaper than a weaker one at a higher setting. Keep your downward effort sweep from where you are now, which is a reasonable approach for steady-state trimming, and always add that single next-tier-up probe. Measure it on your own eval, because the tier order won't tell you which configuration is cheaper.